**Is streaming the only way to read what happens in a Claude Managed Agents session? My cron job can't hold a connection open.**

Polling works too. Session events have three endpoints, two for reading and one for writing:

```
GET  /v1/sessions/{session_id}/events          ListEvents
POST /v1/sessions/{session_id}/events          SendEvents
GET  /v1/sessions/{session_id}/events/stream   StreamEvents
```

ListEvents suits your cron job: it lists events by polling, and the results are paginated. StreamEvents delivers events over SSE (server-sent events) to clients that can stay connected. SendEvents goes the other way and sends events into the session. The Python and TypeScript methods are `client.beta.sessions.events.list`, `send` and `stream`, while Go names the streaming method `StreamEvents`, not `Stream`. All three endpoints need the beta header `anthropic-beta: managed-agents-2026-04-01`.